To send a message to a Claude Managed Agents session (beta) and watch the reply from one shell script, the event stream must stay open while the send command runs. With Anthropic's `ant` CLI, process substitution solves this by parking the stream on a file descriptor stored in `$stream`. After a short pause and the send, `while IFS= read -r -u "$stream" event; do ... done` consumes events line by line, and `exec {stream}<&-` releases the descriptor. This arrangement is the interactive session loop, and it depends on `jq` plus `ant` version 2.14.1 or newer.